`case anthropic.ServerToolUseBlock:` is the branch to add when an Anthropic Go SDK program should log Claude's calls to server-executed tools, such as web search and code execution. It belongs in the `block.AsAny().(type)` switch that runs over `response.Content`. Within the branch, `b.Name` gives the tool's name and `b.JSON.Input.Raw()` gives its input as a raw JSON string.

```go
for _, block := range response.Content {
    switch b := block.AsAny().(type) {
    case anthropic.ServerToolUseBlock:
        fmt.Println("tool:", b.Name, "input:", b.JSON.Input.Raw())
    }
}
```